**How to gather precedent for a new trial protocol using ClinicalTrials.gov in Claude**

These steps show how to ground a new trial protocol in industry standards and earlier studies with the ClinicalTrials.gov connector, a use known as Systematic Protocol Design & Endpoint Benchmarking. Each sample prompt covers a different disease, so substitute your own condition and phase.

1. **Connect the integration.** An individual Claude user opens Settings > Connectors, finds "ClinicalTrials.gov" and clicks "Connect". On Team and Enterprise plans, an organization owner adds it from Admin settings > Connectors by clicking "Browse connectors", then "ClinicalTrials.gov", then "Add to your team".

2. **Check when precedent studies measured their outcomes.** Endpoints are a trial's outcome measures, and each comes with a measurement timeframe. To learn which timeframes earlier trials chose, send a prompt like "Analyze endpoints for completed heart failure trials - what timeframes do they use?"

3. **Look at who earlier trials admitted.** Eligibility criteria are the inclusion and exclusion rules for participants. Claude can show what prior studies typically required, down to particular lab-value thresholds. An example is "What eligibility criteria do Phase 2 NASH trials typically use? Show me HbA1c cutoffs". The second sentence singles out one lab value for a specific answer.

4. **Locate investigators in the field.** Protocol design also involves knowing who conducts comparable research. A prompt such as "Find principal investigators at academic medical centers conducting immunotherapy trials" narrows the search by therapeutic area and by kind of institution.

To examine any one trial more closely, give Claude its NCT identifier. The connector's `get_trial_details` tool retrieves that trial's full eligibility criteria, study design, primary and secondary endpoints with timeframes, and study locations.